A person outside a Claude organization can still find labeled files blocked when using Claude with Microsoft 365. This happens if their work or school account belongs to a Microsoft Entra tenant that the organization connected, because Anthropic's Microsoft 365 connector enforces blocked Microsoft Purview labels for all connector users with such accounts. Two Claude organizations sharing a tenant also affect each other: labels picked by either one are blocked in the connector. The feature behind this is sensitivity label blocking, in beta for Enterprise plans.